**Disconnects and time limits in SSH remote sessions**

Disconnects and time limits for SSH remote sessions in Claude Desktop on third-party (3P) come with three options: keep a long turn running, alert the user, or limit how long engines run with no connection. The engine is Claude Code, which runs on the host reached over SSH and can keep running while Claude Desktop is disconnected. SSH remote sessions require Claude Desktop 1.40609.0 or later.